Pick one credential when creating a C# client for Claude API version `2026-10-21`. With a token, the working form in the Anthropic C# SDK v13 is:

```csharp
AnthropicClient client = new() { AuthToken = token };
```

Adding `ApiKey = apiKey` to that initializer was accepted in v12, which sent the key and the token in separate headers. In v13 the three settings `ApiKey`, `AuthToken` and `ClientOptions.Credentials` exclude one another, though a `null` is ignored. The second non-null one you set triggers an `ArgumentException`.